# Annotated log: one tagging run, four failures

The log below comes from a team's own script that sets project tags through the Claude Admin API. Project tags are in beta, and the script sends the beta header `ce-project-tags-2026-10-09` with each request.

```text
1  project A (created seconds ago)  404  error_code: none
2  project B (created last month)   404  error_code: none
3  project C                        429  retry-after: 12
4  project D (POST)                 503  error_code: none
```

**Why the code column is empty.** Every error follows the standard shape: top-level `type` set to `error`, an `error` object with `type` and `message`, and a `request_id`. The field `error.details.error_code` appears on many `400` and `403` errors, while most others, `404` among them, have no `details` object. Blank codes here are normal.

**Line 1.** A brand-new project can answer `404` for a short time. The script has to send the request again itself, because the SDK doesn't retry this case.

**Line 2.** The status is identical but the handling differs. A `404` for one project or tag key means that the API can't find it, and project B isn't new. The ID needs checking, and the request shouldn't be retried.

**Line 3.** The `retry-after` header gives a number of seconds. The script waits 12 seconds and resends.

**Line 4.** A `503` is resent as well. Project D's tags might already be in place, since a `POST` that returns `503` may have made its change. A repeat leaves the same result either way.

Three of the four lines call for another attempt, and only line 2 goes to a person.